Cost per conversation rose at a hotel group's guest-services desk after the agent moved from Claude Opus 4.8 to Claude Opus 5 with its prompts untouched. Answer quality looks the same, and the team is debating a rollback.

Anthropic measured the same migration on a support-desk evaluation. Prompts written for Claude Opus 4.8 cost more per ticket on Claude Opus 5, with no change in accuracy. After the prompt audit was run over those same prompts, Claude Opus 5 became cheaper than the unaudited version and also more accurate, a gain outside the noise.

Before rolling back, the team can run that audit from Claude Code:

```text
/claude-api prompt-audit
```

It reports what in the prompts and request code was written for a different model and proposes edits as a diff. The hotel's own tickets then show whether the result carries over.